**Opus 4.5 on Google Cloud has a date in its ID. Do all the 4.x Claude models follow that?**

They don't. Claude Models on Google Cloud (Google managed) identifies the deprecated Claude Opus 4.5 as `claude-opus-4-5@20251101`, but four later 4.x models use IDs with no date. Claude Opus 4.8 is `claude-opus-4-8`, Claude Opus 4.7 is `claude-opus-4-7`, Claude Opus 4.6 is `claude-opus-4-6`, and Claude Sonnet 4.6 is `claude-sonnet-4-6`.

Pass the ID unchanged as `model`, as in this Python SDK call:

```python
from anthropic import AnthropicVertex

client = AnthropicVertex(project_id="MY_PROJECT_ID", region="global")

message = client.messages.create(
    model="claude-opus-4-7",
    max_tokens=1024,
    messages=[{"role": "user", "content": "Hey Claude!"}],
)
```